**The Notion Plugin for Claude Code: An Overview**

The Notion plugin is listed in the Claude marketplace on claude.com. It takes two components, Notion Skills and the Notion MCP server, and packages them together as a single Claude Code plugin. Its listing describes the result as bringing a team's Notion workspace directly into Claude Code.

*Working with the workspace.* According to the listing, the plugin supports five kinds of operation. A user can search across the entire Notion workspace, retrieve pages and databases, create new documents, update existing content, and manage database rows. The first two operations find and read material that already exists in Notion, while the other three add to it or change it. All five are available without leaving the development environment.

*The bundled skills.* Four specialized skills come with the plugin, all drawn from the Notion Cookbook: Knowledge Capture, Meeting Intelligence, Research Documentation, and Spec to Implementation. Each is aimed at a different kind of task. Knowledge Capture, for instance, is meant for organizing information, and Meeting Intelligence is meant for processing meeting notes.

The plugin therefore offers general operations on Notion pages, documents and databases alongside a set of four named skills for specific kinds of work, all reached from within Claude Code.